Square brackets work at one level of a Claude API request in the C# SDK and fail at the next. `MessageCreateParams` takes `Messages = [...]` without complaint. Inside a message, the blocks assigned to `Content` need an explicitly constructed `List<ContentBlockParam>`. Writing a bare collection expression in that spot stops the build with compiler error CS9174.

```csharp
// Does not compile (CS9174):
// Content = [new TextBlockParam { Text = "Hello" }],

// Compiles:
Content = new List<ContentBlockParam> { new TextBlockParam { Text = "Hello" } },
```